Writing a Dockerfile feels excessive to a developer at a tea importer who only wants a tiny test server for Claude to call before she connects the real stock tools.

The quickstart for MCP tunnels on Claude Platform, in research preview, runs its sample MCP server from a stock Python image. The `hello-mcp` service in `docker-compose.yaml` looks like this:

```yaml
  hello-mcp:
    image: python:3.13-slim
    working_dir: /app
    volumes:
      - ./hello_server.py:/app/hello_server.py:ro
    command: sh -c "pip install --quiet mcp && python hello_server.py"
    restart: unless-stopped
```

The image is `python:3.13-slim`, and the working directory is `/app`. Her local `hello_server.py`, the sample server script, is mounted read-only at `/app/hello_server.py`. The start command installs the `mcp` package with pip and then launches the script. This service runs alongside the two tunnel containers, `mcp-proxy` and `cloudflared`.